Anthropic's Bug Bounty Program Guidelines are defined on the company's HackerOne program page, at hackerone.com/anthropic. The security policy of the GitHub repository anthropics/claude-tag-plugins, which contains plugins that connect @claude to common SaaS services, points readers to that page under its heading "Anthropic Bug Bounty".